A spreadsheet macro at a touring theater company copies a "risk accepted" label forward from month to month for any Claude Enterprise security control that once had it. The macro's author reasons that the label holds until someone edits the setting or the date runs out.

Security posture has a further condition. An accepted risk is an attestation on a control's current value, the text shown as `current_value` (such as "Off"). If Anthropic rewords that current value, the accepted risk on it is not in effect, even though nobody at the company changed a setting.

The macro should read the label afresh from the Compliance API on each run, through `GET /v1/compliance/organizations/{organization_id}/security_posture`. Controls with an accepted risk in effect are rated `passed` and have a `status` of `failed_check_accepted_risk` or `attested_accepted_risk`. When a control loses that status, comparing its `current_value` with the saved earlier response shows whether the wording changed.